A retired physics teacher with plenty of computing budget wonders whether he should simply add more checkers to every proof he tests. He is using math-olympiad, a Claude Code plugin for competition math with adversarial verification, published in the anthropics/claude-plugins-official repository.

The plugin's reference file `model_tier_defaults.md` answers him directly: budget is not the constraint. It scales the skill's parameters across three model tiers, Haiku, Sonnet and Opus, and names two limits that drive the scaling. The first is diminishing returns, meaning that extra voters (verifiers that confirm or refute a proof) stop helping past a point. The second is what the file calls the asymmetric noise floor: Haiku verifiers are individually less reliable, so the right response is "width not depth." He should therefore pick the settings for the tier he runs rather than spend more across the board.